A Python developer at a furniture wholesaler has copied the same request-and-reply code five times in a row so that Claude can take five steps in a desktop ordering program. Longer orders need a sixth copy.

Claude's computer use tool calls for an agent loop instead. Here is a simplified version for the Python SDK:

```python
client = anthropic.Anthropic()
TOOLS = [{"type": "computer_toolset_20260801"}]

def sampling_loop(model, messages, max_iterations=10):
    for _ in range(max_iterations):
        response = client.messages.create(
            model=model,
            max_tokens=4096,
            messages=messages,
            tools=TOOLS,
        )
        messages.append({"role": "assistant", "content": response.content})

        tool_results = process_tool_calls(response)
        if not tool_results:
            return messages

        messages.append({"role": "user", "content": tool_results})

    return messages
```

Each pass calls the Messages API and adds Claude's response to the history. `process_tool_calls` is the application's helper that runs the requested computer actions in order and collects their results. An empty list means the task is complete. Otherwise every result goes back in a single `user` message and the loop repeats, for at most `max_iterations` passes.